When should a customer who already holds a discount talk to an account representative? Before starting any setup step, including clicking **Subscribe** in Google Cloud Marketplace. Waiting until traffic is flowing is too late for that traffic, because past usage can't have a discount applied to it. The representative can be from Anthropic or from Google Cloud. This advice applies to Claude Models on Google Cloud (Anthropic managed), where Anthropic runs the Claude API and Google Cloud handles access and billing.